**Q: I want my Claude Code mod to keep a single status line on the notification bar and update it. Separately, how do I get a result back from a pane I open?**

Claude Code 2.1.333 (November 30, 2026) added what you need for each.

`$.ui.toast` gained the options `place`, `key` and `priority`. Together they let a mod keep, replace and remove one line on the notification bar.

`$.ui.open` gained `wait`. With it, the call resolves when the pane closes, and it resolves with the `value` passed to `$.ui.close`. A picker pane can therefore hand its choice to `$.ui.close` as the `value`, and the code that opened the pane receives it.